`--settings <file>` applies a JSON settings file to the sessions served by `claude remote-control`, the server mode of Claude Code's Remote Control feature for reaching local sessions from a phone or browser. The file takes the same precedence as one passed with `claude --settings`. The value must be a file path, not a JSON string, and the flag belongs after `remote-control`. It requires Claude Code v2.1.321 or later.

```bash
claude remote-control --settings <file>
```